A teacher might use a curriculum that the relevant subject file does not cover. In that case Claude is instructed to take the "no curriculum named" path and avoid faking terminology specific to that curriculum. Covered curricula pair 1:1 with subjects, OpenSciEd with science and Illustrative Mathematics (IM) with math, and their structures and language sit inline in the subject files. This is how Anthropic's `k12-lesson-plan-creation` skill handles curriculum.